Part of the MSApps Java LSP plugin, which gives Claude real-time Java code intelligence, runs on the user's computer. The plugin's Claude marketplace listing shows this part alongside the `java-lsp` skill as a separate included item and labels it with the words "Runs on your computer". The name of this locally running component is `java`.